Before automating Claude's host rules, ask two questions. First, may this organization add or update rules at all? Some can't, and those storing data outside the US fall in that group. Second, can this particular Bundle be edited by API? Some are changed only in claude.ai, such as the Bundle that an on-call setup attaches. These two restrictions bound what the Claude Tag API, in beta for Claude Enterprise organizations, can do with domain entries, a Bundle's allow and block rules for Claude's network requests.